**Q: Claude Code tells me it "does not support 32-bit Windows". Do I need a new machine? A coworker also said Git for Windows is mandatory.**

Start with which shortcut you launched. The fix for `Claude Code does not support 32-bit Windows` is to open Windows PowerShell itself and not the entry marked x86.

Your coworker's claim is too strong. Claude Code on Windows needs one of two shells: Git for Windows, which provides bash, or PowerShell. The error text says as much: `Claude Code on Windows requires either Git for Windows (for bash) or PowerShell`. If that message appears, install a shell, and either of the two meets the requirement.